Omar's weekly news digest skipped an article overnight, and he wants the chance to approve such links himself. The digest is a Cowork scheduled task that runs on his computer.

A run that starts on its schedule can't ask him about a link, so outside **Skip all approvals** mode Claude continues without the page. There are two situations in which Claude can ask. One is a run that he starts himself with **Run now**. The other is any run after he replies in it, including one that began on schedule.

For a page needed every week, he can add its full address to the task's prompt instead. This describes the latest Claude Desktop version; earlier versions and cloud tasks can differ, not every account has the prompt, and own-model-provider deployments follow admin settings.